# Questions about reading Claude's thinking prefix check error

These answers concern the Messages API's 400 error on models with preserved thinking, such as `claude-sonnet-5-6` and `claude-mythos-5-1`. The error appears when a thinking block fails the prefix check, which happens if earlier content changed or a thinking block between others was omitted or moved.

**Is there an error code to branch on?**
No. The error has no `error.details.error_code`, and its type, `invalid_request_error`, is shared by every 400. Your code has to look at the `message` field, which makes this an exception to the usual advice against matching error text.

**How much of the message is safe to match?**
Match the phrase "The block is bound to a different conversation" and nothing more. The surrounding text is subject to change.

**Does every signature error have the same fix?**
It doesn't. Setting `thinking.block_binding.prefix_mismatch_behavior` (beta header `thinking-binding-controls-2026-08-01`) might not clear errors that lack that phrase. These include a message that goes no further than "Invalid `signature` in `thinking` block", one saying "cannot be modified", and those about `budget_tokens`, `temperature` or a prefilled reply.

**Does a position like `messages.1.content.0` equal my array index?**
Not always. A `role: "system"` message, or a second message in a row with the same role, is counted as part of the message before it, so the reported position can fall below your index. When repairing such a history by hand, strip all `thinking` and `redacted_thinking` blocks.

**Is `input_transformations` numbered the same way?**
No. That response array lists each block the API dropped, and the `path` of an entry counts every message on its own.